**Scanning only what changed, in any language**

A pull request scanner that looks only at the changed files, works with any programming language, and comments its security findings on the PR automatically: this is how Anthropic's README describes the claude-code-security-review GitHub Action. The same feature list credits Claude's reasoning, with Opus 5.6 as the default model, for detecting vulnerabilities and for understanding code semantics rather than only matching patterns. It also names false positive filtering, whose job is to cut noise.